**I saw a "Verified" label on the AppFollow AI Toolkit listing in the Claude marketplace. Am I right that this is about who the developer is?**

Yes, that reading is correct. Verified is the developer tier shown for the AppFollow AI Toolkit plugin, and the Claude marketplace explains it this way: "Verified plugins come from developers whose identity Anthropic has verified." The label therefore speaks to the identity of the plugin's developer, which Anthropic has checked. The same listing files AppFollow AI Toolkit under three categories: Product, APIs and Websites.